A small agency maintains booking sites for several yoga studios, some on PHP 8.0 and some on PHP 8.3, and wants Claude to write class descriptions for all of them. The lead developer needs to know what to install and which servers qualify.

The Anthropic PHP SDK gives PHP applications access to the Claude API and requires PHP 8.1.0 or higher. The 8.3 sites can use it right away, while the 8.0 sites need an upgrade first. Its Composer package is `anthropic-ai/sdk`, and the install command adds Guzzle 7 alongside it:

```bash
composer require "anthropic-ai/sdk" "guzzlehttp/guzzle:^7"
```

Guzzle is the HTTP client. The SDK speaks the PSR-18 standard for HTTP and discovers any installed PSR-18 client on its own, and Guzzle is the recommended one because the SDK configures it for streaming with no additional setup.